**Did Anthropic truncate `MODE_ENTER`? It names "quality patterns" but never explains them.**

Nothing was cut. The brevity is intentional. In the Python orchestration mode example for the Claude API, `MODE_ENTER` is the system message sent once when the subagent fan-out mode turns on. It opens with the goal:

```text
Orchestration mode is on: optimize for the most exhaustive, correct answer rather than the fastest one.
```

Later it says, "See the Workflow tool's description for standing consent, granularity guidance, and quality patterns." That pointer is the design. The reminders only flip the mode and refer to the description of the Workflow tool, the tool that runs subtasks as parallel agents, where the heavyweight instructions live. Look there for the explanations you expected.